Tomás is a graduate student whose thesis folder holds analysis scripts, a Jupyter notebook, exported charts, and a PDF of a paper he is reproducing. To get help from Claude Code, he has been copying text out of each file, pasting it into the prompt, and describing the charts in words.

Claude Code's built-in Read tool makes the copying unnecessary. Read takes a file path and returns the file's contents with line numbers. It also reads images, PDFs, and Jupyter notebooks, so his mix of formats is covered. Tomás can write, "Read my plotting script, the chart it produced, and the paper's PDF, and tell me where my method differs." Size limits apply to large files, and Read refuses extensions that it treats as binary, such as `.xlsx` or `.zip`.